Anthropic Sandbox Runtime (srt) is a tool that enforces filesystem and network restrictions on processes at the OS level. Its Windows support is in alpha. By default, a command sandboxed by srt on Windows cannot connect to anything on `localhost` other than the sandbox's own proxies. A development server is out of reach, a database is out of reach, and so is a server that another sandboxed command started.